**Reading a participant's name, role and pipes in the Zoom Video SDK for Linux**

To find a participant's name or GUID, call `getUserName()` or `getUserGuid()`. Whether they are host or manager comes from `isHost()` and `isManager()`, and their audio status from `getAudioStatus()`, as an `IZoomVideoSDKAudioStatus*`. Their video and share are reached with `GetVideoPipe()` and `GetSharePipe()`, which share one return type, the Level 4 `IZoomVideoSDKRawDataPipe*`. Per the partner-built Zoom plugin's singleton-hierarchy guide in anthropics/knowledge-work-plugins, all of these are methods of `IZoomVideoSDKUser`.

```cpp
const char* name = user->getUserName();
bool isManager = user->isManager();
IZoomVideoSDKRawDataPipe* videoPipe = user->GetVideoPipe();
IZoomVideoSDKRawDataPipe* sharePipe = user->GetSharePipe();
```